A student on a borrowed laptop wants to keep building his Base44 app, but he would rather not copy the project's files onto a machine that isn't his, and he finds the routine of pushing and deploying changes tedious.

The base44-sandbox skill, part of the Base44 plugin in the Claude plugin marketplace, fits his case. It is for developing a Base44 app remotely inside Base44's cloud sandbox using one's own agent. The listing states the two conditions he cares about directly: "no local checkout and no deploy/push commands." The implementation is remote, which is why neither step is needed: the work happens in Base44's cloud sandbox rather than on the laptop. The student uses his own agent with the base44-sandbox skill, and the app is developed in the sandbox without a checkout on the borrowed machine.